The restricted-data gate is one of two hard stops in the `supplier-quote-request` skill of Anthropic's Claude for Manufacturing plugin. It applies to ITAR or export-controlled technical data, and it blocks before the request-for-quote package is assembled, not merely before the package is sent. The skill describes this gate in `reference/hard-stops.md`, the same file that covers the hard stop on a drawing revision that does not match the ERP item master.